**Comparing postures, surfaces, and catalogs in `/scaffold-commerce-agent`**

The interview run by `/scaffold-commerce-agent`, a commerce-builder Claude Code plugin command from anthropics/commerce-agents, asks for a posture, meaning the deployment's relationship to the goods it lists.

| Posture | What defines it | How the purchase is completed |
|---|---|---|
| Single store (default) | One store | After the `checkout` card, the app's own checkout route or the platform's hosted checkout URL |
| Marketplace | Third parties author the listings | The options include one handoff per seller |
| Referral surface | Lists other sellers' offers; owns no cart, payment, or order lifecycle | Those systems are marked absent, `checkout` is removed with the cart, and the handoff is the deployment's own presentation extension |

Where a checkout URL is used, it comes from `StorefrontBackend.checkout_handoff` or from the host at render time.

Surfaces are compared separately. A surface is a UI, a text-only channel, a console, or headless, and each one receives a renderer mode. The mode is `components` for a surface that renders `ui` events and `text` for one whose shell formats each payload as text.

Catalogs differ too, and the domain question, which sets `domain_search_notes` and `domain_rules`, asks how. If anything is sold with options such as size, color, or tier, the platform may model them as parent and child records, as rows linked by a group key, or as a product shell with variants. The question also asks whether a price depends on the request (dates, a store, an account), whether one item comes from several sellers, and, for a merchant agent, which figures the platform cannot supply. Left unanswered, it assumes no options, one price per item, and all figures available.